# Walkthrough: Claude Code at a gateway, configured from the Enterprise Admin Console

An organization routes model traffic through a gateway and wants Claude Code in the terminal to use it. All of the fields below are in the Enterprise Admin Console under **Organization settings > Desktop 3P**.

The work starts on the **Connection** page. Once **Inference provider** and that provider's fields are filled in, Claude Code sends model requests to the provider or gateway named there. This doesn't hold when the provider is Claude Platform on AWS or Claude Models on Google Cloud (Anthropic managed).

Next comes **Enable tool search** on the **Capabilities** page, a field that matters at a gateway. Claude Code uses MCP tool search there unless the field is off, and the field requires Claude Code 2.1.359 or later.

What Bash commands can reach on the network is controlled by a different field, **Allowed egress hosts**. With hosts listed, Bash commands on macOS, Linux, and WSL2 run in the sandbox. They can reach the listed hosts, the organization's OpenTelemetry endpoint, and `api.anthropic.com` unless **Block nonessential telemetry** is on. The list doesn't limit Bash commands on native Windows or where the sandbox can't start, and a developer's own settings can exclude a command from the sandbox.

Two more **Capabilities** switches round out the setup. **Skip WebFetch domain check** makes Claude Code skip the domain safety check. **Disable bundled skills and workflows** turns off the skills and workflows that come bundled with Claude Code.